**Worked example: from a candidate target to a methods section**

Consider a hypothetical scientist who is studying a candidate target and has single-cell data from a treatment experiment. The steps below map that project onto use cases that Anthropic's Claude Science product guide lists for Claude Science.

1. **Assess the target.** The scientist asks for a target and indication assessment. Claude Science supports this work from PubMed, ChEMBL, ClinicalTrials.gov and Open Targets, together with internal program files.

2. **Analyze the data.** For single-cell RNA-seq, Claude Science covers clustering, identification of markers and analysis of treatment response. Had the project produced other data, related use cases would apply: genomics from FASTQ sequencing files through alignment, quality control and variant calling; CRISPR screen design and analysis; or phylogenetic and evolutionary analysis.

3. **Refine the figure.** The scientist describes a change to the clustering figure in plain language. The guide calls this "surgical figure iteration", and every version is saved.

4. **Draft the methods.** Claude Science drafts the methods section from the artifact's provenance bundle.

Steps 3 and 4 belong to the stage named "Polish and publish". According to the guide, this is where results become defensible outputs, meaning figures that carry provenance, methods sections that match the code, and manuscripts that are edited in place. The figure and the methods section in this example correspond to the first two of those outputs.